Aisha is building a practice-interview site and wants candidates to turn on their camera and microphone and see themselves on screen. In the Zoom Video SDK for Web, as the Zoom plugin's video-sdk skill shows, these are separate steps on the media stream obtained after joining. `startVideo()` and `startAudio()` start the user's own media. Showing the picture takes `attachVideo()`, which returns an element that the app appends to the DOM. The local user's ID comes from `client.getCurrentUserInfo()`.

```javascript
await stream.startVideo();
await stream.startAudio();

const currentUser = client.getCurrentUserInfo();
const myVideoElement = await stream.attachVideo(
  currentUser.userId,
  VideoQuality.Video_360P
);
document.getElementById('my-video').appendChild(myVideoElement);
```

Here `stream` is the result of `client.getMediaStream()`, and `VideoQuality` is a named import from `@zoom/videosdk`. The same `attachVideo(userId, VideoQuality.Video_360P)` call renders other users when given their IDs.